Searching for tools has a dedicated feature on Claude Platform, and an engineer who meets `defer_loading` in an integration's code will find it explained in the same place. The question can arise while reviewing tool handling for preserved thinking, where a tool list that grows between requests invalidates earlier reasoning on Claude Opus 5.5 and other covered models. The feature to read about for either subject is the tool search tool.